# Prompt review: a compliance brief request for Claude Cowork

**Submitted draft**

```
Summarize this regulation.
```

**Comments**

1. Nothing ties the request to the company. Asking Claude to read the rule "against our product descriptions and current policies" turns a 400-page text into an applicability call, and the brief then refers to products by name.
2. There is no baseline. Requesting "what changed from the prior rule" skips the parts already complied with and moves new obligations to the top.
3. The draft never asks which provisions apply and why.
4. No actions or dates are requested. "What we need to do and by when" makes each applicable provision an owner-ready task with a deadline.

**Revised prompt**

```
Read this regulation against our product descriptions and current policies. Draft the compliance brief: what changed from the prior rule, which provisions apply to us and why, and for each what we need to do and by when. Save it to the folder for product and compliance leads.
```

**Notes on the revision**

"The folder" is the working folder. It is a single folder on the user's machine holding the regulation PDF, product descriptions and current policies, selected with **Add folder** in the Claude desktop app. Claude reads from it and saves the brief and action table there.

This prompt does not depend on the Regulatory Legal plugin, so it runs even when an admin manages plugins and that one isn't available yet.

Two additions improve the draft. Placing a past brief you like in the folder lets Claude match its structure and voice. Appending "flag any provision where you're not sure it applies to us" shows the reviewer which applicability calls to check first.